# Pre-release checklist for an agent that receives several Claude tool calls at once

This list applies to agents on the Claude API whose responses may hold multiple `tool_use` blocks, each asking the application to run a tool.

**1. The model ID is supported.** Parallel tool use works with these models, grouped by version number:

- 5.x: `claude-opus-5-6`, `claude-sonnet-5-6`, `claude-opus-5-5`, `claude-sonnet-5-5`, `claude-haiku-5-5`, `claude-fable-5-2`, `claude-mythos-5-2`, `claude-fable-5-1`, `claude-mythos-5-1`
- 5: `claude-fable-5`, `claude-mythos-5`, `claude-opus-5`, `claude-sonnet-5`
- 4.x: `claude-opus-4-8`, `claude-opus-4-7`, `claude-opus-4-6`, `claude-sonnet-4-6`, `claude-opus-4-5-20251101`, `claude-haiku-4-5-20251001`
- Preview: `claude-mythos-preview`

**2. Each custom tool has been classified.** A tool that only reads and depends on nothing else is usually safe to run alongside others, which lowers latency. One that changes something, touches shared state, or must follow another step might be better placed in a sequence.

**3. Computer use and browser use calls bypass any concurrent path.** When one turn brings several member calls of either tool, called a batch action, the agent executes them in their listed order, one by one, and goes no further than the first failure.

**4. Skipped batch-action calls use the prescribed wording.** The computer use tool and the browser use tool each fix the exact text to return for calls left unexecuted.

**5. Results are gathered before replying.** However the calls were scheduled, all `tool_result` blocks for the turn are sent in one user message.

**6. Text comes last.** If that message includes any text content, every `tool_result` block precedes it.

Items 5 and 6 are the two formatting rules that keep parallel tool use working as the conversation continues.